**`adapt_request` in the Anthropic Ruby SDK**

`adapt_request` is where the Bedrock and Vertex platform clients of the `anthropic` gem perform protocol translation. It moves `model` into the URL and puts `anthropic_version` and `anthropic_beta` into the body. The repository's CLAUDE.md classes this as mapping, not rewriting. That distinction matters because the same file forbids contributors from rewriting or second-guessing a request the caller built, and the translation in `adapt_request` does not break that rule.